# Field guide: where to look in a Bedrock session thread

Calling Get Session Thread (Amazon Bedrock), part of the Claude API's beta Managed Agents interface, gives you a `BetaManagedAgentsBedrockSessionThread` object, which represents an execution thread within a `session` on Amazon Bedrock. This guide maps common questions to the fields in Anthropic's example response.

**To identify the agent,** read `agent.id`, `agent.name`, `agent.description` and `agent.version`. The example agent is Researcher, described as "A focused research subagent.", at version 1. The object marks itself with `type` set to `"agent"`.

**To see how the agent is configured,** read `agent.system` for its system text, and the three arrays `agent.tools`, `agent.skills` and `agent.mcp_servers`.

**To find the model and its settings,** open `agent.model`, which has four fields:

| Field | Example value |
|---|---|
| `agent.model.id` | `"us.anthropic.claude-sonnet-5-5"` |
| `agent.model.effort` | `{"type": "low"}` |
| `agent.model.inference_geo` | `"inference_geo"` |
| `agent.model.speed` | `"standard"` |

Two of these are shaped differently. `speed` is a plain string, whereas the effort level sits one step deeper, at `agent.model.effort.type`.

**To get the thread's timings,** leave `agent` and read the top-level `stats` object:

```json
{
  "active_seconds": 0,
  "duration_seconds": 0,
  "startup_seconds": 0
}
```

All three values are zero in the example. They are separate figures, so pick `stats.active_seconds`, `stats.duration_seconds` or `stats.startup_seconds` by name.